To understand how people build the skills needed to collaborate with AI, Anthropic looks at thousands of conversations on Claude.ai and measures 11 behaviors that can be observed in them. This measurement is called the AI Fluency Index, and Claude Academy carries the report describing it, "Anthropic Education Report: The AI Fluency Index".